**I assumed the Claude Agent SDK's session functions talk to the running agent and only know about chats my own app started. Can they see what I did in the Claude Code CLI?**

Both assumptions are off. The session management functions in the Python Claude Agent SDK (v0.1.51 or later), namely `list_sessions()`, `get_session_messages()`, `rename_session()`, `tag_session()` and `fork_session()`, are pure file operations on `~/.claude/projects/`. They work whether or not the agent subprocess is running.

They also see the same transcripts that the Claude Code CLI writes, so CLI conversations are visible to them alongside the ones created through `query()`. To keep experiments apart from your real Claude Code sessions, give them a dedicated `cwd`.